**Q: One of my tools can return thousands of records. What does mcp-builder's Node guide want me to do about that?**

Three items in its quality checklist deal with big outputs. Pagination, meaning results delivered a page at a time, should be properly implemented where applicable. Large responses should be checked against a CHARACTER_LIMIT constant and truncated with a clear message when they are too long. Filtering options should also be offered for any result set that could grow large. These come from the code quality group in the Node/TypeScript MCP server guide of the mcp-builder skill (anthropics/skills repository), which covers v1 of the TypeScript SDK, `@modelcontextprotocol/sdk`, and is meant for projects already using v1.